**Q: What actually checks Claude's actions in Claude Code's auto mode?**

A classifier does. In auto mode, the Claude Code permissions mode where Claude makes permission decisions on your behalf, the classifier reviews each tool call before that call runs. It looks for potentially destructive actions, and Anthropic gives three examples: mass deleting files, sensitive data exfiltration, and malicious code execution. The review happens ahead of execution, so a risky action can be blocked before it takes effect. Anthropic notes that the classifier may still allow some risky actions, so the check lowers risk without removing it.